**Choosing Where to Start with OpenAI Ads by Markifact: A Decision Guide**

OpenAI Ads by Markifact, a plugin in the Claude marketplace, brings the creation, management and reporting of OpenAI Ads into Claude. OpenAI Ads are ads in ChatGPT. The right starting point depends on what the user needs, and the plugin's listing supports the following choices.

**If the plugin is new to you,** begin with the skill named getting-started. It is meant for onboarding, and it teaches how to discover and run marketing operations with the Markifact plugin.

**If you are unsure how to pick a connection or an account, or how to work with files,** getting-started covers those topics too. The listing also assigns it to general guidance on the plugin's workflow.

**If you want to know how your ads or your account are doing,** use the skill named openai-ads, which handles OpenAI Ads reports and account audits through Markifact. The listing says that Markifact's OpenAI Ads (ChatGPT ads) MCP pulls performance reports.

**If your task involves product feeds, pixels or audiences,** openai-ads is again the skill to use. The listing names all three among the things the MCP manages, together with budgets and bids.

**If you want to build or alter something,** such as a campaign, an ad group, an ad or a budget, openai-ads covers creating and changing these. Plan to review the result before it takes effect, because the listing says that every change waits for the user's approval.